**Our traces show Claude Opus 4.8 working things out in its head when it has tools sitting right there. Should I worry?**

Usually not. Claude Opus 4.8 tends to prefer reasoning over making tool calls, and in most cases that preference leads to better results.

When your application does need more tool use, you have two ways to get it. One is to increase the effort parameter, the setting that trades token spend for intelligence, since higher effort raises the amount of tool usage. The other is the prompt: tell Claude Opus 4.8 explicitly when each tool should be used and how to use it properly. A low count of tool calls is worth acting on when it conflicts with what your scenario requires.